Exchanging a Zoom OAuth authorization code for tokens means POSTing to `https://zoom.us/oauth/token` with three params: `grant_type` set to `'authorization_code'`, the `code`, and the `redirect_uri`. The app's credentials travel in the request's auth option, with the client ID as username and the client secret as password:

```javascript
auth: {
  username: CLIENT_ID,
  password: CLIENT_SECRET
}
```

The partner-built Zoom plugin for Claude demonstrates this exchange with axios in its Authorization Patterns reference, in an example function named `handleOAuthCallback(code)`.